**If I wrap my internal MCP server as custom tools, does all of its data stay on my network?**

*My understanding was that Anthropic sees nothing at all once the worker in my self-hosted sandbox is the MCP client.*

That overstates it. In Claude Managed Agents (beta), wrapping an MCP (Model Context Protocol) server as custom tools means the server needs no inbound connection from outside your network, but three things still reach Anthropic:

- the tool definitions you declared on the agent
- the input of every call
- the result your worker posts back

For example, if a wrapped tool looks up an order, Anthropic receives the tool's name, description and schema, the order ID passed as input, and whatever response the worker returns for that call.